**Shape of `content` in a `system.message` event**

*Python SDK, Managed Agents. What does `content` look like for mid-session system context, and is there a size rule?*

In Claude Managed Agents, `content` on a `system.message` event is a list of text items, each with `"type": "text"` and a `text` string. The list accepts from 1 to 1000 items.

```python
client.beta.sessions.events.send(
    session.id,
    events=[
        {
            "type": "system.message",
            "content": [
                {"type": "text", "text": "The user's current timezone is America/New_York."},
            ],
        },
    ],
)
```

This call appends one item to the session's system context, where it applies to the accompanying turn and every turn after it. It works only when the agent's primary model supports `system.message`; otherwise the result is a `model_does_not_support_mid_conversation_system` validation error.